The setup repairs available for a Claude Enterprise MCP tunnel address an install whose setup needs fixing. One repair repeats setup. The other revokes a CA, meaning a certificate authority, and it applies to a CA that is unused. A related case has its own procedure: when setup stored an incorrect domain or ID, that stored value is corrected.